**Q: I read that Claude Tag has limits around Amazon ECR, CodeArtifact, and object names. We store an IAM access key in a custom AWS SigV4 connector, so I figure we're exempt. Correct?**

No, you aren't exempt. Claude Tag's limits on Amazon ECR and AWS CodeArtifact apply to a stored access key too, and so do its limits on object names. Entering an access key ID and secret access key under the **AWS SigV4** credential type of a custom connector doesn't remove either set of limits. Check both before you rely on the connector for ECR, for CodeArtifact, or for work where object names matter.